**Can instructions be updated without touching the top-level system prompt?**

Developers who need to give Claude a new instruction partway through a conversation, while keeping earlier thinking valid, leave the top-level `system` value alone and append a message with `role: "system"`. Whether that works depends on both platform and model. Provided the platform takes mid-conversation system messages, no model with preserved thinking is excluded from them. Those are the models on which editing the system prompt can invalidate later thinking, fail the prefix check, and produce a 400 error.